**Briefing: how parts of an html-plan page point at each other**

An html-plan page is a tree of claims, each a `doc-claim` element with one exhibit. Several attributes connect one part of the page to another by a matching value.

**A link to a claim.** Giving a `doc-claim` an `id` lets `<a href="#id">` point at it. When the target is closed, the link opens the way to it.

**A call row to a claim.** A call row is one line of a call tree, and it ends with its location in the code:

```
+     POST /api/scheduled                      @ web/src/api/scheduled.ts:9
```

A level-3 claim, the level that answers "Where?" with code, can carry `at="path:line"`. With `at="web/src/api/scheduled.ts:9"`, tapping the row above opens that claim. If the claim has no `<p>`, the file name stands in as the claim.

**A pin to a mockup element.** Inside a `doc-mock`, `data-ref="name"` turns an element into a comment target, and `<doc-pin ref="name" title="…">` attaches a numbered pin to its corner. The attributes `anchor="tr|tl|br|bl|r|l|c"` and `offset="dx,dy"` control the position, and pins on neighbours should use different anchors. The pin describes only, through a title of a few words and an optional sentence. Comments go on the mockup itself.

The name `at` therefore has two meanings. On a level-3 `doc-claim` it holds `path:line`, while on a `doc-pin` the form `at="x%,y%"` places a pin that has no element.

One more `doc-claim` attribute concerns position in the tree rather than linking: `aux="shared"` and `aux="scope"` identify the two unnumbered branches that come last.